Hobbyists design guitar pedals with a circuit assistant that has Claude reason through component values before each answer. The visible chat is short, yet the context fills quickly. The developer wants the earlier reasoning out of the way while leaving the users' messages and Claude's answers unsummarized.

This need is narrower than what server-side compaction addresses. Compaction (beta, for Claude 4.6 and later models and Claude Mythos Preview) summarizes earlier parts of a conversation, while context editing on the Claude API serves more specialized cases. Its thinking block clearing strategy manages thinking blocks, the reasoning Claude produced, from earlier turns.

Whether it is needed depends on the model. Some Claude models keep previous thinking blocks, which then stay in context unless cleared. On models that strip them, the API drops them automatically. Context editing also offers tool result clearing for old tool results in agentic workflows.